To look up an Anthropic OpenTelemetry destination from Terraform, the one thing a configuration must supply is the destination's ID, a string beginning with `tdst_`. It goes in the `destination_id` argument. If extra values are needed in the `anthropic-beta` request header, they can be listed as strings in the optional `betas` argument, and they are added to the provider's own `betas` rather than replacing them. These are the only two inputs of the Anthropic provider's `anthropic_beta_telemetry_destination` data source.